When several tool calls run in parallel in Claude Code, there is a moment after the entire batch has resolved but before the model is called again. A user-defined hook (a shell command, HTTP endpoint, MCP tool call, LLM prompt or subagent that runs automatically) can act at that moment. The event that marks it is called `PostToolBatch`.